The internal-investigation skill, in the employment-legal plugin of Anthropic's claude-for-legal repository, gives Claude three instructions for updating an existing investigation memo. Claude asks: "Want me to update the full memo, or just the affected sections?" It preserves prior drafting when it applies the updates. It also marks each changed section, until the attorney reviews it, with this tag:

```
[UPDATED: date]
```